# Sprint Planning Notes: Sizing Five Claude Platform Tickets

The team sized the backlog created by the releases of August 19 and 20, 2026.

**Ticket 1: Drop two headers from Messages API calls. Small.** From August 19, a Messages request on the Claude API could reference an uploaded file without `files-api-2025-04-14` and load Agent Skills through `container` without `skills-2025-10-02`. The Skills API (`/v1/skills`) left beta too. Requests still carrying the Skills header worked unchanged, so that half has no urgency.

**Ticket 2: Clean the group-sync script. Small.** The Admin API endpoints for Claude Enterprise (claude.ai) members, invites, groups, and custom roles exited beta on August 19. Group and custom-role requests no longer required `anthropic-beta: ce-user-management-2026-07-13`, and sending it was still accepted unchanged.

**Ticket 3: Move off `computer_20251124`. Large, deferred.** Upgrading to `computer_toolset_20260801` altered both the request shape and the tool handling, so a renamed identifier would not finish the job. The earlier beta versions of the computer use tool stayed available, which lets us schedule this later.

**Ticket 4: Clear removed APIs for Python SDK v1.0. Medium.** The August 20 release needed Python 3.10 or later. It removed the legacy Text Completions API, the `temperature`, `top_p`, and `top_k` parameters on Messages methods, and the tool runner's client-side `compaction_control`. The owner will work through the v1 migration guide in the `anthropic-sdk-python` repository, which gave before-and-after snippets for every change.

**Ticket 5: Switch HTTP objects to `httpx2`. Medium, ships with ticket 4.** v1.0 moved from `httpx` to `httpx2`, a maintained, API-compatible fork. Custom `http_client`, `Timeout`, and transport objects had to be built from it, while the `DefaultHttpxClient` helpers were unchanged. Our tracing library patches `httpx`, so startup code gains this:

```python
import httpx2

httpx2.alias_httpx()
```